# Review comments on a team guide to `/ship` in Claude Code

A teammate drafted these onboarding notes for `/ship`, the Claude Code command that opens a pull request, reviews it, and works on feedback and failing checks:

```text
1. Deny Read(./notes.txt) so the file stays out of the commit.
2. No need to check for secrets; /ship scans for them.
3. Public repos: leave changes uncommitted on the default branch.
4. Bitbucket with an API key: /ship pushes for you.
5. Start a watch in any repo you contribute to.
```

**Line 1.** A deny rule like `Read(./notes.txt)` has no effect on what `/ship` commits. Stash the file with `git stash push -u -- notes.txt` instead.

**Line 2.** The only thing `/ship` checks is the file name, `.env` being one example. A key pasted inside an ordinary source file would go unnoticed, so ask people to read their files first.

**Line 3.** `/ship` makes no commit in a public repository. The author has to commit the change personally, on a branch other than the default one.

**Line 4.** On bitbucket.org, gitlab.com, and Azure DevOps, `/ship` won't push when you use a Claude API key. The same holds for a cloud provider such as Amazon Bedrock, a Claude apps gateway, and a HIPAA-ready organization.

**Line 5.** This needs a warning. A watch is Claude's ongoing checking and fixing of the pull request, and it belongs only in repositories where you trust everyone who can merge to the base branch or push to your branch. Each of them can run programs on your computer using your credentials.